Connecting to the Model Context Protocol (MCP) server in `mcp_server.py` and printing its tools takes one `async with` block in the Python project of the Claude Academy course "Introduction to Model Context Protocol". The block passes the server's `command` (`"uv"`) and its `args` (`["run", "mcp_server.py"]`), then awaits `list_tools()` on the resulting `client`. The async context manager receiving those two arguments is the developer-written class `MCPClient`.

```python
async with MCPClient(
    command="uv", args=["run", "mcp_server.py"]
) as client:
    result = await client.list_tools()
    print(result)
```